A developer copying Claude Managed Agents PHP code into an existing project should check which SDK release is installed. Releases of the Anthropic PHP SDK before 1.0.0 expect a `type:` argument on most `::with()` calls, so examples that leave it out do not match those releases. The line below has no such argument, and the version requirement for code in this style is PHP SDK 1.0.0 or later.

```php
use Anthropic\Beta\Agents\BetaManagedAgentsAutoPolicy;

$policy = BetaManagedAgentsAutoPolicy::with();
```